**Allowing local plugin marketplaces under one directory prefix**

To let Claude Code use any local marketplace stored beneath a chosen folder such as `/opt/approved/`, an administrator can match paths with a regular expression instead of naming each one. The expression applies to the `path` value of `file` and `directory` marketplace sources. Without a leading `^`, it would match wherever the text appears in a path, so the anchor is what ties it to the start. This entry type is `pathPattern`, placed in the managed allowlist `strictKnownMarketplaces` as `{ "source": "pathPattern", "pathPattern": "^/opt/approved/" }`.